**How to Add the Databricks Connectors to a Claude Organization**

Connecting Claude to a Databricks workspace involves three roles in sequence: a Databricks workspace admin, a Claude organization owner, and each person who will use the data.

**Databricks workspace admin, before anything else**

1. Turn on Managed MCP Servers on the workspace Previews page. MCP is the open standard behind these connectors.
2. If the workspace restricts incoming IP addresses, allow Claude's addresses too.

**Claude organization owner, once for each Databricks server**

1. Go to Organization settings > Connectors.
2. Click "Add" (the button may read "Add connector") and choose the custom option. If "Web" and "Desktop" then appear, select "Web."
3. Enter the integration URL for the Databricks workspace.
4. Name the integration.
5. Follow any remaining prompts to finish.

The owner repeats these steps because the Functions Server, the AI Search Server and the Genie Agent Server are each a separate connector. Distinct names make them easy to tell apart, for instance "Databricks UC" for Unity Catalog functions, "Databricks Search" for semantic search, and "Databricks Genie Agent" for natural language queries.

**Each individual user**

The owner's work makes the connectors available but does not connect anyone. Every user still connects each Databricks connector from their own connectors. In Claude.ai and Claude Desktop, authentication with the Databricks connectors is handled via OAuth.